A new batch of records reaches a case manager late on a Friday, and he wants to know what happens if nobody sorts it by hand. On Eve Legal, an AI platform for plaintiff-side law firms, the steps run in sequence. When a new document lands, Claude classifies it, triggers the right workflow, extracts its contents, and builds it into the chronology of the case and the downstream drafts. Lawyers then work with all of this conversationally, chatting with their cases directly inside Eve. Anthropic's case study ties this independence to an architectural change. About a year before the case study, Eve moved the whole system from a retrieval-augmented generation (RAG) architecture to an agentic one, and the case study says that is when the workflows earned their autonomy.